**Do requests need magic words?**

Omar coordinates marketing for a furniture maker and has set up two sets of custom instructions for Claude, known as skills: one for brand styling and one for building web pages. He asks whether colleagues must type exact words to set them off, and whether only one can apply at a time.

According to Anthropic's November 19, 2025 article "How to create Skills: Key steps, limitations, and examples", Claude evaluates a request against skill descriptions using semantic understanding. The process is not keyword matching, because Claude determines contextual relevance.

The article also says multiple skills can activate if they address different aspects of a request. A request for a web page in the company's style has two such aspects, so both of Omar's skills could be invoked.